On Monday, a game developer picks up Friday's Claude Code conversation with `--resume`, and Claude refers to a commit SHA that is three days old. Her script attaches the latest commit to each prompt, so she suspects a bug.

The script is a `UserPromptSubmit` hook returning `additionalContext`. Claude Code stores that injected text in the session transcript. When a session resumes with `--continue` or `--resume`, it replays the saved text for past turns of mid-session events such as `UserPromptSubmit` and `PostToolUse`, without running those hooks again. Timestamps and SHAs in those turns therefore go stale.

For a fresh value at resume time, she can add a `SessionStart` hook. It runs again on resume, with `source` set to `"resume"`, or to `"fork"` when `--fork-session` is added, so it can refresh its context.